**Admin and Developer roles in the Claude Console (Claude Platform on AWS)**

**Admin** and **Developer** are the two Claude Console roles on Claude Platform on AWS. Admin grants access to all Claude Console pages and settings available for the platform. Developer grants read access to usage, cost, and rate limit information. On pages such as **Workspaces**, **Agents**, and **Credential vaults**, the principal's AWS IAM policies determine what either role can view and manage.